Compaction in the Claude API is a beta mechanism that handles conversations whose context has grown large. It runs on Anthropic's side: the server writes a summary of the earlier context automatically and returns it to the caller as a content block of type `compaction`. The client has one obligation in return, which is to include that block in the history it sends on later requests. Compaction works with Fable / Mythos 5/5.1/5.2, Opus 4.6+ and Sonnet 4.6+. In the TypeScript SDK, storing the whole reply keeps the block:

```typescript
messages.push({ role: "assistant", content: response.content });
```